**I'm new to document processing and keep seeing the word "partition" in the description of Unstructured Transform. What does that step give me?**

In Unstructured Transform, a plugin in the Claude marketplace, partitioning means splitting a document into structured elements. The element types named for this step are titles, paragraphs, tables, lists and images. The step also provides layout and page metadata with those elements. For a report that has headings, body text and a few tables, the result is a set of distinct elements with layout and page information. Partitioning comes first in the plugin's configurable pipeline as listed, ahead of optional enrichment, chunking and embedding.